**Plugins API: paginated, and closed under HIPAA readiness**

The Plugins API lists your organization's plugin IDs, and it delivers them page by page. Those IDs are the values you place in a Claude Tag Bundle through the Claude Tag API, a beta for Claude Enterprise organizations only. Code that collects IDs from it has to follow the pagination. Get Bundle Plugins works differently: it reads one Bundle and returns that Bundle's entire plugin list in one response. Organizations with HIPAA readiness enabled cannot use the Plugins API.